**CircleCI MCP Server: day-to-day project management**

The CircleCI MCP Server is a remote server, hosted by CircleCI, that connects Claude to CI/CD pipelines, and its uses include routine project management. The Claude marketplace listing names two tasks under that heading. One is checking component versions across the user's fleet. The other is pulling usage data, which serves cost and consumption analysis.